To make an email client react automatically when something happens in a mailbox, Anthropic's Email Agent Demo uses listeners: TypeScript files that watch email events and execute custom logic once a condition matches. The skill that writes these files is called listener-creator. Its definition is the file `email-agent/agent/.claude/skills/listener-creator/SKILL.md` in the claude-agent-sdk-demos GitHub repository. Because the whole demo is meant for local development only, Anthropic warns against running it in production or at scale.